**Constants and variables in Claude's vision support**

A useful way to learn a cross-platform feature is to separate what never changes from what does. For vision, Claude's image understanding, three things are constant.

The first constant is maturity. The feature is stable on each of its seven platforms: Microsoft Foundry, Claude Models on Google Cloud (Google managed), Claude Models on Google Cloud (Anthropic managed), Amazon Bedrock (bedrock-runtime), Amazon Bedrock, Claude Platform on AWS, and the Claude API.

The second is model coverage. Every Claude model supports images, and no platform narrows the list for this feature.

The third is activation. A developer does not turn vision on. It is "Always on" in the Messages API and "Always on" in Claude Managed Agents.

The variables are also three in number: the source types accepted for an image (base64 data, a URL, or a Files API `file_id`), the size limits, and the APIs for which vision is listed. Comparing platforms for an image workload means comparing along these lines.

Microsoft Foundry shows how the variables move independently. Its entry has no note limiting source type or size, yet it lists one API, the Messages API, with all models. Amazon Bedrock has the opposite profile: it lists both APIs and accepts base64 sources only.

Technique is a separate subject from availability. A developer who wants Claude to make sense of a chart or lift the entries from a form can study the multimodal recipe in the cookbook, at https://platform.claude.com/cookbook/multimodal-getting-started-with-vision, which collects tips and best practices for such tasks.